Can an agent's spend be limited when the advisory token countdown from the Messages API is out of reach? That situation arises for anyone building on Claude Managed Agents. The countdown belongs to task budgets, a beta feature for select models that tells Claude how many tokens remain in an agentic loop, and Managed Agents does not offer it. The replacement for capping spend on that API is a different feature: session budgets.